**I was taught that short rules in capitals are the strongest way to instruct an LLM. My voice app's Claude prompt says "NEVER use ellipses". Can that be improved?**

Yes. For current Claude models (including Claude 4.6 and later and Claude Haiku 4.5), the bare rule is the less effective form:

```text
NEVER use ellipses
```

A version that states the reason is more effective:

```text
Your response will be read aloud by a text-to-speech engine, so never use ellipses since the text-to-speech engine will not know how to pronounce them.
```

The second prompt contains the same prohibition, and it also tells Claude where the output is going and what problem ellipses cause there. That motivation gives Claude more information about your goal, and Claude can generalize from it.